**Q: My Zoom recording bot left me with a separate raw video file and raw audio file. Can I get a single MP4 from them in one go?**

A: Yes, one ffmpeg command handles it. The Linux Meeting SDK guide in the Zoom plugin for Claude passes both files as inputs, each preceded by its own format flags, since raw YUV and PCM files have no headers:

```bash
ffmpeg -video_size 640x360 -pixel_format yuv420p -f rawvideo -i video.yuv \
       -f s16le -ar 32000 -ac 1 -i audio.pcm \
       -c:v libx264 -c:a aac -shortest output.mp4
```

The first line describes the video as 640x360 frames in I420/YUV420 planar format with no container. The second describes the audio as signed 16-bit little-endian PCM at 32kHz in mono. The third carries the output options `-c:v libx264`, `-c:a aac` and `-shortest`.